**No separate switch for sign-in and human-check prompts**

An admin who searches the Claude Desktop on third-party (3P) configuration for a key that controls the password prompt or the human-check prompt in tasks won't find one, because both are part of the built-in browser in version 20.3155.0 and later. The password prompt can also reach sites open in the user's own browser. For that, the Claude in Chrome extension must be on too, and the installed extension version must support it. These two prompts are named the secure sign-in form and the CAPTCHA card.